`sudo chown -R root:root agent-identity` sets ownership of the agent identity key directory on a Docker Compose stack of self-hosted Claude Managed Agents. Run it in the directory that holds `agent-identity`, and skip it on Docker Desktop on macOS or rootless Docker. Before it, move the directory if the archive contains a `compose` directory:

```bash
mv agent-identity compose/agent-identity
```

Once the Compose file and settings file are edited, run `docker compose up -d` from the Compose file's directory instead of restarting.